**`list_sessions()`**

`list_sessions()` in the Python Agent SDK lists past sessions together with their metadata and returns a `list[SDKSessionInfo]`. It is a synchronous function that returns immediately, so it is called without `await`. The optional `directory` argument restricts the list to one project directory. When `directory` is omitted, the result covers sessions across all projects.

```python
from claude_agent_sdk import list_sessions

for session in list_sessions(directory="/path/to/project"):
    print(f"{session.summary} ({session.session_id})")
```